**The CA script for a self-hosted Agent Proxy pod**

The CA script makes the certificate authorities (CAs) and the listener certificate for Claude Code's self-hosted Agent Proxy (public beta), following the same steps as for a VM. For a Kubernetes pod, run it on a machine you trust and under your own account. Set its `DEST` variable to a new folder in your home directory, and set `OWNER` to your account. The private keys it leaves in that folder are temporary copies: delete them once they're stored in their Kubernetes Secret.